`type:` is an argument that versions of the Anthropic PHP SDK before 1.0.0 require on most `::with()` calls, the static calls that build typed parameter objects. Anthropic's Claude Managed Agents examples for PHP target 1.0.0 and later and leave the argument out, so they do not run unchanged on an earlier release. The call below is written in the 1.0.0+ style.

```php
use Anthropic\Beta\Agents\BetaManagedAgentsWebSearchToolConfigParams;

$webSearch = BetaManagedAgentsWebSearchToolConfigParams::with(enabled: false);
```